# Troubleshooting: Claude Code plugin policy isn't behaving on one machine

Administrators control which plugins Claude Code installs and allows through managed settings, the organization-wide policy delivered from the claude.ai admin console, through MDM, or as a `managed-settings.json` file. When a machine doesn't follow that plugin policy as expected, four symptoms deserve a look before anything else.

**1. Claude Code won't start.** A `managed-settings.json` that isn't valid JSON stops Claude Code from starting. The error it prints names the file, so you know which one to open and repair.

**2. The policy seems absent.** Start Claude Code in a terminal on the affected machine and run:

```
/status
```

Find the list of setting sources in the output. The entry you want is `Enterprise managed settings`. When that entry is missing, the managed source didn't load on this machine.

**3. A marketplace is refused.** A marketplace is a catalog of plugins that Claude Code fetches from a git repository, a URL, or a local path. If a user reports that one is `blocked by enterprise policy`, one of your organization's settings is producing the message, and the next step is to identify that setting.

**4. A disabled plugin keeps loading.** The user switched a plugin off in their own `~/.claude/settings.json`, yet Claude Code loads it anyway. The cause is a different settings source that turned it back on. A managed `enabledPlugins` entry that force-enables the plugin is one example of such a source.